**`match client.messages().create(params).await`, arm by arm (Rust)**

`client.messages().create(params).await` in the Claude API Rust SDK yields a result that one `match` can handle completely. The `Ok` arm prints the reply text. A guarded `CallError::Api` arm catches rate limits only, a `CallError::Timeout` arm catches timeouts, and the final arm converts any remaining error with `.into()` and returns it.

```rust
use anthropic::{ApiErrorKind, CallError};

match client.messages().create(params).await {
    Ok(message) => println!("{}", message.text()),
    Err(CallError::Api(error)) if error.kind() == ApiErrorKind::RateLimit => {
        eprintln!("Rate limited: {error}");
    }
    Err(CallError::Timeout(error)) => eprintln!("Timed out: {error}"),
    Err(error) => return Err(error.into()),
}
```